"Why aren't signups growing?" and "get us more customers" are the kind of plain-language requests a user can make in Claude and have passed to an AI growth agent. By the account in its marketplace listing, that agent keeps its own memory of three things: the company, its ICP (ideal customer profile), and what has worked before. Once it has done the work, its report comes back in the same conversation. The agent is Revnu, which Claude reaches through the Revnu connector.